**One-liner to print the identifier Claude asks for when adding a Cloud KMS key?**

Claude needs the key's full resource name when a customer-managed encryption key (CMEK) from Google Cloud KMS is added. This gcloud command returns it:

```bash
gcloud kms keys describe <your-key-name> \
  --project=<your-project-id> \
  --location=<region> \
  --keyring=<your-keyring-name> \
  --format="value(name)"
```

The result follows this format, covering the project, location, key ring and key:

```text
projects/<your-project-id>/locations/<region>/keyRings/<your-keyring-name>/cryptoKeys/<your-key-name>
```

Pass the entire string to whoever adds the key in Claude. In the Google Cloud console, **Copy resource name** in the key's **Actions** menu gives the same value.